**Q: My understanding is that the Funnel plugin only passes raw marketing numbers to Claude, with nothing about what they mean for my business. Is that right?**

No, not according to how Funnel is described in the Claude marketplace. The listing says that "Funnel brings all your marketing data, semantics, and business context to Claude in one trusted integration". That names three things. The marketing data is one of them, and the other two are semantics, meaning what the data signifies, and business context. The listing presents all three as arriving through a single integration, and the word "trusted" is the listing's own description. It says that this integration covers Google Ads, LinkedIn Ads, HubSpot and many other platforms.